On the train home, a game developer thinks of a fix for a bug that bothered him all afternoon. Normally he would email himself a note and wait until he is back at a keyboard. The Claude mobile app, available for iOS and Android, lets him start and monitor Claude Code tasks while away from his computer. From the app he can begin a cloud session, which runs in the cloud and not on his own machine, then check its progress from his phone. For a session that runs locally, the app offers Remote Control, a Claude Code feature for steering work on his own machine from another device; he sets that up by running `claude remote-control` or `/remote-control`. The app is in Apple's App Store and on Google Play.